Between prompts, a data engineer named Hana often waits twenty minutes for a pipeline to finish. She has taken to sending Claude Code throwaway messages every few minutes, hoping that the earlier conversation stays cached.

Hana uses Claude Code on Claude Platform on AWS, the Anthropic-operated Claude API with AWS authentication and billing. Prompt caching is already on there, since it is enabled automatically. What matters for her is the cache TTL (time to live), which defaults to 5 minutes, shorter than her waits. One environment variable requests a 1-hour TTL instead:

```bash
export ENABLE_PROMPT_CACHING_1H=1
```

The longer lifetime has a cost: the API bills 1-hour cache writes at a higher rate. Hana should check the prompt caching pricing before turning it on, while someone who prompts steadily can stay with the 5-minute default and set nothing.